To find out how a plant's system could be reached, the Claude for Manufacturing plugin consults its own registry of known systems first. Only a system with no registry row triggers a search for a vendor-published MCP server, and only a system with no MCP falls back to the access tier that the registry lists for systems of its kind. Checking ends for a given system as soon as one of these three answers. This ordering is defined in Step 12, Connector options, of the plugin's `onboarding` skill.